Yuki is a computer science student whose capstone project only needs to react when someone presents their screen. She asks whether her class can skip the events about people joining, leaving, or changing audio and video.

It can ignore them, but it can't leave the methods out. A class deriving from `IZoomVideoSDKDelegate`, the event interface of the Zoom Video SDK on Windows, must implement all the required callbacks. The `ScreenShareManager` example in the Zoom plugin of Anthropic's knowledge-work-plugins repository writes the unused ones as empty overrides, including `onSessionJoin`, `onError`, `onUserJoin`, `onUserLeave`, `onUserVideoStatusChanged` and `onUserAudioStatusChanged`. That list is partial: the example omits the rest for brevity and says to implement all other required callbacks as empty.

```cpp
void onSessionJoin() override {}
void onError(ZoomVideoSDKErrors errorCode) override {}
void onUserJoin(IZoomVideoSDKUserHelper*, IVideoSDKVector<IZoomVideoSDKUser*>*) override {}
void onUserLeave(IZoomVideoSDKUserHelper*, IVideoSDKVector<IZoomVideoSDKUser*>*) override {}
void onUserVideoStatusChanged(IZoomVideoSDKVideoHelper*, IVideoSDKVector<IZoomVideoSDKUser*>*) override {}
void onUserAudioStatusChanged(IZoomVideoSDKAudioHelper*, IVideoSDKVector<IZoomVideoSDKUser*>*) override {}
// ... implement all other required callbacks as empty
```